**Choosing your own compaction point for scripted Claude Code sessions**

You may want a `claude -p` run (Claude Code without the interactive interface) or an Agent SDK session to compact at a different size than Anthropic's per-model default, which is called `auto`. That default is in effect only while no window of your own is configured. To leave it behind, open your Claude Code settings and set the auto-compact window there.